**What Stops and What Keeps Running in Claude Code 2.1.286**

Claude Code, Anthropic's agentic coding tool for the terminal and IDE, often has work in progress when a user interrupts it: shell commands, servers, subagents and background agents. Version 2.1.286 changed what happens to that work in four situations.

The first concerns the send-now key, ctrl+enter. Pressed in a subagent's view, it moves the subagent's running command to the background, so the user's message is read right away. A skill's own shell command is treated in a similar way: ctrl+enter now moves it to the background, where earlier it ended the command.

The second applies in VS Code. Stop and Escape end only the current turn. Background agents keep running, and the user stops them one by one from the agent map. In the same release, the "✻ Claude Code" status bar item began to show in every window, so Claude can be opened when no file is open.

The third runs in the opposite direction. A session launched with the `--bare` flag starts no background tasks, and a shell command that reaches its timeout under `--bare` now stops instead of moving to the background. The flag also limits the session to the MCP servers named on the command line and sends the model no system reminders.

The fourth is about order at shutdown. The `/exit` command has a Remove worktree option, and since 2.1.286 the removal runs after Claude Code stops the servers and shells it started in that worktree. The reason is specific to Windows, where those servers and shells could keep the folder from being deleted.